At least 16,000 tokens, or at least 64,000 with a streamed response when the effort level is `xhigh` or `max`: these are the recommended minimums for requests to Claude Opus 5.6 that use the Claude API's beta threshold compaction. That model's summaries of older context run long, and a low limit can truncate or lose them without an error. The request parameter that takes these values is `max_tokens`.